**I came across a Claude plugin called Finaloop. What is it supposed to be?**

Finaloop is a plugin listed on the Claude marketplace, at claude.com/marketplace/plugins/plus-margins. The address ends in "plus-margins" rather than the plugin's name, but the listing itself is titled Finaloop. It describes the plugin as "Your business financial brain" and says that users can talk to every number in their business in real time. That tagline is the listing's own description of the product: a way to question a company's financial figures conversationally through Claude. The page carries an "Add to Claude" button.